Source addresses for OpenTelemetry span deliveries are not fixed on Claude Platform on AWS: the IP addresses that deliveries come from can change. An endpoint registered as a telemetry destination should therefore authenticate deliveries with a request header, not with an IP allowlist. A destination's configuration includes headers for this purpose, for example an `authorization` header with the value `Bearer YOUR_OBSERVABILITY_API_KEY`.